**Briefing: the Allo plugin on the Claude marketplace**

Allo is a plugin listed on the Claude marketplace at claude.com/marketplace/plugins/allo. Its tagline reads "Send SMS, pull transcripts, and manage CRM contacts." A CRM, or customer relationship management system, holds the contacts and deals that a sales team works with.

*What it does.* According to its listing, Allo lets a user do three kinds of work directly from Claude: send and receive SMS messages, pull call transcripts and recordings, and manage CRM contacts and deals.

*How it is positioned.* The listing calls Allo "an AI-powered sales communication connector that keeps your conversations and CRM in sync without switching tabs." That description is the listing's own claim about the product.

*How its tools are named.* Each tool named on the listing starts with the prefix `allo_`. Examples include `allo_crm_search`, `allo_get_me`, `allo_get_calendar` and `allo_get_team_analytics`. The listing gives these tools by name only, without parameters or descriptions.

*Calls and dialing.* Four of the named tools concern phone calls and the dialing queue:

- `allo_add_call_tags`
- `allo_add_to_dialing_queue`
- `allo_get_dialing_queue`
- `allo_get_call_flow`

Two of the four begin with `allo_add_` and two with `allo_get_`. The dialing queue appears in both halves, with one "add to" tool and one "get" tool.